Someone at a freight-insurance broker proposes removing whichever certificate entry looks oldest, since nobody remembers which entry goes with which server. Claude reaches the broker's claims lookup tool through an MCP tunnel in Claude Enterprise, installed in two places.

Guessing is risky here. Revoking a certificate authority (CA) makes requests fail immediately on any install that still uses it, until an Owner adds it again or you replace it. The reliable link between an install and an entry is the CA fingerprint. Printed on an install, it is a SHA-256 value of 64 hexadecimal characters that shows which CA under **Certificates** on the tunnel's page belongs to that install.

Print it for both installs before asking an Owner or Primary Owner to revoke anything. The fingerprint commands apply to release 3.0.0 or later; on earlier releases, get the fingerprint from your Anthropic account team and revoke no certificate until then.